Dmitri, who maintains an internal reporting app, wants Claude to query a database that listens on a socket on his own laptop. The tool connections he has seen for Claude Code all point at web addresses, and his database has none.

What fits here is a local stdio MCP server. MCP, the Model Context Protocol, lets Claude Code use tools beyond its built-in set, and its servers either run as hosted services or on your machine. A local stdio server is a program that Claude Code starts as a subprocess, rather than a service reached over a URL. It suits tools that need local resources such as a browser, the filesystem, or a database socket.

He registers one by giving `claude mcp add` the command that starts it, as in this browser example:

```bash
claude mcp add playwright -- npx -y @playwright/mcp@latest
```